A release job for a Claude Enterprise organization might upload a plugin version, promote it to be the served version, and adjust one group's installation setting. Each of those steps is a `POST` or `DELETE` request to the Plugins API, as are deleting a plugin and setting a marketplace's default, and all of them depend on `write:plugins`. Adding a final step that retrieves the uploaded plugin changes the requirement, because the write scope carries no read permission. The job's key then needs both `read:plugins` and `write:plugins`.